**Worked example: a gateway alias in Claude Code**

A platform team runs an LLM gateway at `ANTHROPIC_BASE_URL` and publishes a model under its own alias, `team-default`. The alias points to a model released before Claude Opus 4.8. Developers report two different `400` errors.

The first names the `thinking` field or the `adaptive` tag. Adaptive reasoning has no beta header. Claude Code sends this body field for Claude Opus 4.6, Claude Sonnet 4.6, Claude Haiku 5.5, Claude Fable 5 and later models:

```
thinking: {"type": "adaptive"}
```

Claude Code doesn't recognize `team-default`, so it treats the name as a current model and includes the field. The error occurs when the upstream model build doesn't accept it, and the fix is to upgrade the upstream. On Opus 4.6 and Sonnet 4.6, developers can set `CLAUDE_CODE_DISABLE_ADAPTIVE_THINKING=1` instead.

The second error reads `Unexpected role "system"`. For Claude Opus 4.8, models released after it and unrecognized model IDs, Claude Code places some reminder and attachment text in `messages` as `role: "system"` entries, again without a beta header. The alias counts as unrecognized. Claude Code retries without system messages after such a rejection. To stop them for this alias, the team adds a `modelOverrides` entry to the settings it distributes.

One engineer suggests describing the alias with the `ANTHROPIC_DEFAULT_*_MODEL_SUPPORTED_CAPABILITIES` variables. Those do nothing behind an `ANTHROPIC_BASE_URL` gateway. They declare model capabilities only under `CLAUDE_CODE_USE_BEDROCK`, `CLAUDE_CODE_USE_VERTEX`, `CLAUDE_CODE_USE_FOUNDRY` and `CLAUDE_CODE_USE_MANTLE`.